"The enterprise AI transformation guide for retail" is a guide from Anthropic, and its first chapter is a foreword titled "The AI imperative for retail: what separates leaders from laggards." The foreword begins by describing the intense pressure on retail leaders. It names three sources of that pressure: razor-thin margins, Amazon and digital-native brands elevating customer experience expectations, and customers who demand instant gratification with personalized service.